**How do I attach my encryption key to a workspace?**

*I created a CMEK external key and have its `ekey_` ID. I expected something like an attach method on `external_keys`, but I only see `create` and `validate`. What am I missing?*

The attachment is made from the workspace side. In Claude's Admin API, linking a customer-managed encryption key (CMEK) external key to a workspace is an ordinary workspace update that sets `external_key_id`. With the Python SDK:

```python
client.beta.organization.workspaces.update(
    "<workspace-id>",
    external_key_id="ekey_...",
)
```

The first argument is the ID of the workspace, and `external_key_id` takes the ID of your key. `client.beta.organization.external_keys` handles creating and validating the key at `/v1/organizations/external_keys`, and `client.beta.organization.workspaces.update` does the attaching.